**Worked Example: Reading the Numbers Behind Claude 3 in Cody**

Anthropic's case study on Sourcegraph reported three figures about Claude 3 models in Cody, Sourcegraph's AI coding assistant. Each one measures something different and has its own scope.

**About 75 percent: code insert rate, Cody Free users.** The code insert rate concerns code that users take from Cody's suggestions and insert directly into their files. It rose by approximately 75 percent after Claude 3 Sonnet was rolled out as the default model to Cody Free users. As a purely illustrative calculation, a starting value of 100 raised by 75 percent becomes 175, or 1.75 times the original. That fits the case study's statement that users were taking almost twice as much code, which it said indicated an increase in code quality.

**2x: response speed, Claude 3 Sonnet against Claude 2.1.** Claude 3 Sonnet, the free plan's default model, returned chat and command responses at twice the speed of Claude 2.1, Anthropic's previous model. The case study also credited it with improved coding abilities.

**Roughly 55 percent: model choice, Cody Pro users.** This number describes adoption. Within the month after the launch, about 55 percent of Pro users changed their default model to the new Claude 3 models.

The 75 percent and 55 percent figures therefore come from different groups of users, Free and Pro, and describe different behavior.

Alongside the measurements came an engineer's judgment. Philipp Spiess, a software engineer at Sourcegraph, said: "Claude 3 models excel at following instructions, generating production-ready code without requiring manual intervention or code snippets."